# Choosing how to install the Claude Enterprise MCP tunnel stack on Kubernetes

The tunnel stack for an MCP tunnel in Claude Enterprise can be installed with Helm, Argo CD, `kubectl apply`, or Kustomize. The choice depends on your tooling and on who creates the certificates for the stack's proxy, `mcp-proxy`.

**Choose Helm** for a direct install from the verified chart. Keep `mcp-tunnel` in the release name, and chain the rollout check to the install.

```bash
helm install mcp-tunnel \
  oci://us-docker.pkg.dev/anthropic-public-registry/charts/tunnel:<chart-version>@<chart-digest> \
  -n mcp-tunnel \
  -f values.yaml &&
  kubectl -n mcp-tunnel rollout status deployment/mcp-tunnel
```

**Choose Argo CD** if it manages your cluster, and plan for three points:

* The Application takes the install's name and targets the namespace of that name. Pointing the Application of a running tunnel stack at a new install replaces the running stack.
* A release older than Argo CD 3.1 needs a source with a `chart` field, which takes only a version. You must copy the verified chart to your own registry with immutable tags and specify the exact version.
* The **Your own CA** option, where you create the certificate authority and give it to the setup component, takes two syncs. Set `setup.skip: true` after the first, and sync again. Otherwise, later setup runs can hand running pods a certificate that the tunnel doesn't trust.

**Choose `kubectl apply` or Kustomize** to deploy the manifests that you rendered to `rendered.yaml`. This route requires the **Your own server certificate** option. Apply the file with `kubectl apply -f rendered.yaml` or Kustomize, and then run `kubectl -n mcp-tunnel rollout status deployment/mcp-tunnel`.